A single response from the Claude Compliance API's List organization users endpoint holds at most 1000 members, and at most 500 if the caller asks for no particular size. Any cap from 1 through 1000 can be requested instead of that default. The setting that controls this on `GET /v1/compliance/organizations/{org_uuid}/users` is the optional query parameter `limit`, which takes a number.